**`--load-interval` in the MCP Inspector**

`--load-interval <sec>` adds an `intervals` array to an MCP Inspector load-test summary. Calls are bucketed by completion time, one entry per interval, and empty intervals are kept. An entry starts with `startMs` and `endMs` and continues with the same counts, rates, latencies and message tallies that the run's totals have. This time series lets a GC pause or a slow leak in the middle of a run show up where whole-run figures would average it away.

```bash
mcp-inspector --cli <server> --method tools/call --tool-name search \
  --tool-arg query=mcp --load --load-duration 30 --load-interval 5
```